When a show closes, a theater company takes Claude out of that production's Slack channel. The stage managers still want the cue discussions for a future revival, so the developer adds a step to the closing checklist.

Claude Tag session transcripts have no default retention period, but four events delete them: removing the channel from Claude Tag (apart from what a channel removal leaves), deleting the channel in Slack, disconnecting the workspace or Enterprise Grid, and uninstalling the Slack app from a workspace. The new step is to export first, through the Compliance API remote session endpoints (Claude Enterprise):

```bash
curl --fail-with-body -sS \
  "https://api.anthropic.com/v1/compliance/apps/sessions/remote/$SESSION_ID/messages" \
  -H "x-api-key: $ANTHROPIC_COMPLIANCE_ACCESS_KEY" \
  -H "anthropic-version: 2026-10-21"
```

The script keeps requesting pages until `next_page` is `null`. A deleted transcript cannot be retrieved through the Compliance API afterward.